**Before paying for the first round of prompt iteration**

Each round of tuning a Claude application against an eval is paid for, and a run of rounds is wasted if the eval was too coarse to register the gain. The remedy comes up front: decide what improvement is worth acting on, then pick the case count and repetition count in one decision. A set of fifty-plus inputs with a random held-out slice works, as does a smaller set with more reps. This planning step is sizing the eval for hill-climbing.